**We deploy across several clouds. Do I need a different Claude Fable 5.2 model string for each?**

Only Amazon Bedrock differs. The ID `claude-fable-5-2` works on the Claude API, where the model is open to all customers, and on Claude Platform on AWS. It's also the ID on Claude Models on Google Cloud, both Anthropic managed and Google managed, and on Claude in Microsoft Foundry, where it runs on Anthropic infrastructure.

```python
model = "claude-fable-5-2"
```

On Amazon Bedrock, Claude Fable 5.2 is reached on the `bedrock-runtime` endpoint only, with an inference profile ID such as `global.anthropic.claude-fable-5-2`. Fast mode on Claude in Microsoft Foundry has its own ID, `claude-fable-5-2-fast`.